Before/after transcript pairs are side-by-side evidence in the report that ends `/claude-api hillclimb`, the eval-driven loop for improving a Claude-powered app. Each pair takes a single prompt and shows its transcript under the baseline and under the winning version. The report includes two or three, chosen from cases that illustrate the behavior the changes were targeting, so the reviewer sees the quality change directly and does not have to take the score on faith.